Two sign-in options, a handful of shell settings and no clear idea of how they interact: that is where a freelance data engineer stands on the afternoon he tries to connect his coding assistant to Google Cloud. He worries that one login might clash with another without any error to warn him. The on-demand webinar "Ship Code Faster with Claude Code on Vertex AI", on Anthropic's claude.com site, addresses this stage directly. Its material on getting Claude Code up and running on Vertex AI includes three topics. The first is how the OAuth and API key authentication methods differ. The second is how environment variables behave across sessions. The third is how to avoid silent auth conflicts, meaning clashes in authentication that give no visible warning. Each of his doubts matches one of those topics, so he watches the webinar before finishing his setup.